`anthropic-beta: ce-plugins-2026-09-01` is a header that the Claude API's Get Plugin Version endpoint (Plugins API, Claude Enterprise organizations only) accepts but does not require. Leaving it out brings one obligation: the request must then send the `anthropic-version` header. This call omits the beta header and supplies the version header:

```bash
curl https://api.anthropic.com/v1/organizations/plugins/$PLUGIN_ID/versions/$VERSION \
    -H 'anthropic-version: 2026-10-21' \
    -H "Authorization: Bearer $ANTHROPIC_API_KEY"
```